`last_error`, under `delivery_health.traces` in the Anthropic Terraform provider's `anthropic_beta_telemetry_destination` data source, is a short message describing the most recent failed delivery to an OpenTelemetry destination. Examples are `temporary DNS failure`, `TLS failure`, `timeout`, `connection failure`, `invalid address`, `HTTP error (status 503)` and `redirect (status 301)`. One message covers two situations: `invalid address` is reported both when the hostname doesn't exist and when the address isn't publicly routable.